Some questions to Tomás's homework-help agent come back quickly and others drag, although both kinds look equally simple. He suspects retries but has no numbers.

The Claude Cookbook "Tool evaluation" recipe reports call count and duration per task, which makes this comparison possible. Its September 2025 sample report, from Python code with the model set to `claude-sonnet-4-6`, contained such a pair. On the photon energy task, the example calculator tool accepted the first expression, and the task needed 1 call and 8.61 seconds. On the task of finding the larger root of 3x² - 7x + 2 = 0, the agent hit syntax errors with `sqrt` and `^`, and the task needed 4 calls and 16.37 seconds. Both were marked correct.

Tomás can line up the Tool Calls and Duration fields of his own tasks, then read the Summary of each slow one for errors.